**When slow tool calls mean dropping `thread`**

Suppose most of your async tool calls in the Claude Messages API take minutes to finish. By the time you send a late result (one delivered for a call that Claude made earlier), the conversation's message thread may be gone, because threads are short-lived. The symptom is a 404 error on the request with that result. If this would affect the majority of late results, the fix is to leave `thread` off and send the conversation without it.